Certain setup commands stopped working in background sessions (the terminal-free sessions of Claude Code's research-preview agent view) in v2.1.208: the session declined them and printed a message pointing to the alternative. The affected commands were `/install-github-app` and the `/mcp` settings list with its authentication actions, and they stayed blocked until v2.1.213 permitted them with a terminal attached. For that one release, v2.1.208, model selection was limited too. The `/model` picker was declined, and a typed `/model <name>` changed the current session without saving a new default.